**Uploading a skill without making a ZIP**

A custom skill doesn't always have to be zipped before it goes into claude.ai or the Claude desktop app. If the skill is one Markdown file, you can add that file on its own, provided its YAML frontmatter contains both `name` and `description`. A file with the `.skill` extension can be added as well. Counting the ZIP archive of the skill folder, the upload step takes three formats: ZIP, `.skill`, and a single `.md` file.